**New to tool use here. My app runs a tool that looks up a policy manual and hands it back to Claude. Is there a way for Claude to cite that manual, or do citations not work for things a tool returns?**

Citations can work there. Since September 3, 2025, the Claude API has supported citable documents in client-side tool results. A client-side tool is one that runs on your side, like your manual lookup, and the tool result is what your application sends back to Claude afterward. With this support, the manual can be returned as a citable document inside that tool result.